**More data for status lines and stop hooks in Claude Code 2.1.145**

A status line that displays the current GitHub repository or pull request could draw on new data from May 19, 2026, when Claude Code 2.1.145 added repo and PR information to the status line's JSON input. That information was included only when detected. Hooks that run on the Stop and SubagentStop events also received more input in that version, in the form of two fields called `background_tasks` and `session_crons`.